# Reference card: telling an Anthropic client which AWS region to use on Bedrock

Claude on Amazon Bedrock's `bedrock-runtime` endpoint can be called with a regional (CRIS) model ID, whose prefix names a geography. The client's AWS region must be one that this prefix covers, such as `us-west-2` for `us.`. Each tool takes the region in its own way.

| Tool | How the region is given |
|---|---|
| Python SDK | `AnthropicBedrock(aws_region="us-west-2")` |
| TypeScript SDK | `new AnthropicBedrock({ awsRegion: "us-west-2" })` |
| Ruby SDK, explicit | `Anthropic::BedrockClient.new(aws_region: "us-west-2")` |
| Ruby SDK, no arguments | `AWS_REGION` environment variable |
| Rust SDK | `.region("us-west-2")` on `bedrock::ClientBuilder` |
| C# SDK with `AnthropicBedrockCredentialsHelper.FromEnv()` | `AWS_REGION` environment variable |
| `ant` CLI | `ANTHROPIC_BEDROCK_REGION` environment variable |

Two different variables appear in the table. The C# client and the argument-free Ruby client read `AWS_REGION`, while the CLI example sets `ANTHROPIC_BEDROCK_REGION`:

```bash
ANTHROPIC_BEDROCK_REGION=us-west-2 ant messages create \
  --model us.anthropic.claude-opus-5-6 \
  --max-tokens 1024 \
  --message '{role: user, content: "Hello, world"}'
```

Python and TypeScript share the class name `AnthropicBedrock` but obtain it differently. Python imports it from the `anthropic` package, and TypeScript takes it as the default export of `@anthropic-ai/bedrock-sdk`. Both then call `client.messages.create`.

```python
from anthropic import AnthropicBedrock

client = AnthropicBedrock(aws_region="us-west-2")

message = client.messages.create(
    model="us.anthropic.claude-opus-4-6-v1",
    max_tokens=256,
    messages=[{"role": "user", "content": "Hello, world"}],
)
```

**Version caution.** Claude Opus 4.6 and other models numbered 4.6 or lower don't support API version `2026-10-21` on Bedrock, the default of the latest SDK version, and can return a 400 error. For them, install with `pip install -U "anthropic[bedrock]<2"` or `npm install @anthropic-ai/bedrock-sdk@0`.